Marta runs a two-person firm that sells scheduling software to dental clinics. She finds the leads, writes the first emails, tracks open deals and gets ready for every call herself. She wants one add-on for Claude that covers this whole range of selling work instead of a single piece of it.

The Claude marketplace lists a plugin called Sales, at claude.com/marketplace/plugins/sales. According to its listing, Sales helps with five areas: prospecting, outreach, pipeline management, call preparation and deal strategy. Those areas line up with Marta's week, from finding clinics to contact, to keeping track of open deals, to deciding how to approach a particular one. To get it, she opens the listing page and selects "Add to Claude."